**Worked example: raising effort partway through a turn in Claude Code**

A developer is using Claude Code 2.1.311 in the terminal with Claude Sonnet 5.5 through the Claude API. Her session's effort setting is at a level below xhigh, and she wants to keep it there for most of her work.

*Case 1: before the turn starts.* She has one request that she wants handled at xhigh effort, so she includes the word `ultrathink` in her prompt. That turn runs at xhigh, and the spinner says it is thinking with xhigh effort. Her session's effort setting is not altered, since the keyword raises only the one turn.

*Case 2: after the turn has started.* Later she sends a request without the keyword, and Claude Sonnet 5.5 begins working on it. Partway through, she decides the task deserves more effort. She types `ultrathink` while the work is under way, and what remains of that turn is raised to xhigh. As in the first case, the session setting is left alone.

*Case 3: a different provider.* A colleague runs Claude Code through Amazon Bedrock and asks whether he can do the same thing. He cannot, because Amazon Bedrock is a provider where `ultrathink` is unable to raise effort. Anthropic's guidance for such providers is to set the effort level instead of relying on the keyword.